**Audit logs and data retention controls (Enterprise plan only)**

Audit logs and data retention controls belong to the security and data controls that exist on the Claude Enterprise plan only. Requesting audit logs is permitted for Owners and the Primary Owner, and managing data retention controls is permitted for the same two roles. Admins and Users on an Enterprise plan can do neither, and the two permissions are not part of the Team plan.